**`resumption_token_required` when the token was left out**

`resumption_token_required` tells a developer using Resumable Messages, a Claude Platform beta, that a request needed a resumption token and had none. This 400 code occurs when `messages` ends in a server tool call, a server tool result or an incomplete `thinking` block. It also occurs on a message thread when a continue request from a paused response has empty `messages`. In these cases, add the token. Without one, continue without a token: retry an earlier resuming request, start again, or ask Claude to continue.